At the end of a quarter, Daniel, who edits posts for a nonprofit's gardening community on Discord, wants to know how the group's communications performed overall and how the writing could improve. A colleague also asks whether the same tool could single out individual members.

The relevant skill is `discord-community-reporting` in Discord Messages Skills by Automations.app, a Claude marketplace plugin that Automations.app developed independently of Discord. It does two things: it summarizes authorized aggregate Discord community communication outcomes, and it suggests editorial improvements. "Aggregate" means results for the community as a whole, which suits Daniel's question, provided the material is authorized. The colleague's idea falls outside the skill, which works without member profiling or private scraping. Like the rest of the plugin, it is instruction-only and has no connection to a Discord account.